The Zoom plugin's Mail reference (`references/mail.md` in the rest-api skill, part of Anthropic's knowledge-work-plugins repository) carries a warning about scopes. It says that Zoom Mail API scope names are defined per operation and frequently use granular names. Its instruction follows from that: "Check the API Hub operation page for the exact scopes before implementation."